**I found a `Claude Code started without` warning, but it's under a different session's ID than my auto mode test. Unrelated, I take it?**

Don't dismiss it. On a Claude Code self-hosted runner, that `[runner:warn]` line can be logged under an earlier session's ID, so filtering by your test session alone may hide it. Search the whole log since the runner last started.

The warning means your wrapper script or `command` hook either dropped a variable or file descriptor that the runner passes, or started an older Claude Code. Follow the advice the line prints. It's one of the things to look for when no `auto mode server check` line appears for a session, a check that needs v2.1.341 or later on runner and session. Self-hosted environments are in public beta on Team and Enterprise plans.